**Worked example: a first hire in Germany**

Suppose an HR business partner tells in-house employment counsel, "We're making our first hire in Germany." The company uses the `employment-legal` plugin from Anthropic's claude-for-legal GitHub repository and has never planned an expansion to that country.

The remark matches one of the cues that the plugin's `expansion-kickoff` skill lists for itself. Its description says to use it when someone says "first hire in [country]", and it gives "we're hiring in [country]" and "expansion to [country]" as the other two phrases. Any of the three points to the same skill.

Counsel types the command with the country as its argument, matching the skill's argument hint `[country name]`:

```
/employment-legal:expansion-kickoff Germany
```

Had counsel typed only `/employment-legal:expansion-kickoff`, the skill would have asked which country was meant before going further.

Claude then works through the kickoff, starting with intake and including the flags that are specific to the country. No German tracker exists yet, so there is no earlier file to flag. When the work is complete, the skill has Claude write one. The location follows a fixed pattern, with `[slug]` as the part that varies by country:

```
~/.claude/plugins/config/claude-for-legal/employment-legal/expansion-[slug].yaml
```

If the company later expands to a second country, running the command with that country's name produces a separate tracker under the same pattern. Counsel treats the results as drafts, since the plugin's README says that a lawyer reviews, verifies and decides.